Calls to the Usage and Cost Analytics API are report reads. They return a Claude Platform organization's actual usage and cost figures without invoking a model, so no tokens are consumed. Access depends on holding the right credential, and which credential that is varies with the type of organization and the platform it uses. Individual accounts have no such credential, so a developer on one estimates the token profile from application code instead.